Rows in a spreadsheet are the destination for a city's citizen-complaint tool, so every value has to sit at one level. Pothole reports and noise reports share some columns, and the Java developer has been copying those fields into each class to avoid nesting.

Extending a base class does the job with structured outputs in the Claude Java SDK. When the SDK derives a JSON schema from a subclass, inheritance produces flat JSON, with inherited and new properties side by side:

```java
static class Base { public String a; }
static class Derived extends Base { public String b; }
```

```json
{
  "a": "hello",
  "b": "world"
}
```

Put the shared columns in a base `Report` class, extend it for each complaint type, and pass the subclass to `outputConfig(Class<T>)`. Holding the shared class as a field is composition, which nests the output.